Every month, an administrator at a nonprofit asks Claude to check partner agreements against the same house rules. She keeps those rules in a note and pastes them at the start of each new chat. Some months she forgets a paragraph, and the results come out uneven.

Projects in Claude remove that copying step. Projects allow a user to upload relevant context and set instructions that Claude follows in each project chat. She uploads the house rules to a project, sets instructions for how the check should be done, and holds her monthly chats inside that project.

Contract review is one use, but the approach works for any recurring workflow where Claude should apply consistent standards, follow specific approaches, or remember important context. The context and instructions apply to chats within that project.